**Design note: what we capture while a workflow run is live**

*Problem.* Our service uses dynamic workflows in Claude Managed Agents (beta, `managed-agents-2026-04-01`), and engineers need enough detail to explain a failed run. The end event alone falls short. `program_error` is returned when the workflow's code fails, when the workflow breaks a rule other than a limit, and when it lets a thread's failure, or a failure to create a thread, end the run. A broken dependency can take that last path, so the error type doesn't separate our dependencies' faults from the workflow's.

*Decision 1: follow each run thread's own stream.* The primary thread receives cross-posted lifecycle events for run threads (`session.thread_created`, `session.thread_status_*`), and thread webhooks are sent for them. Message events are not cross-posted, and `session.error` for a model, MCP server or credential failure arrives on the failing thread's stream. We file status events by `session_thread_id`, so a worker's state is never recorded as the primary thread's.

*Decision 2: store the agent definition, not an agent ID.* A workflow can define its own inline agent. Such a thread's `agent` has `type: "inline"` and no `id`, `version` or `multiagent`. We save the `name`, `description` and `system` that the workflow assigned, along with the other fields, which describe what the agent runs with.

*Decision 3: expect threads to close early.* The server may archive a thread as soon as it returns its result or the run finishes with it, and always does so by the run's end; the status becomes `terminated`. A thread still running or waiting on our client is stopped beforehand. Any call from it still waiting on us is void, and we record it that way.